# Review comments on a Claude Code setup checklist for new teammates

A colleague proposed this checklist for people joining a team that uses Claude Code:

```
1. Ask someone to write up how we use Claude Code.
2. Run /terminal-setup to get Shift+Enter newlines in any terminal.
3. Run /web-setup.
4. Run /update-config to change your theme and model.
```

**Line 1.** An experienced teammate can generate this with `/team-onboarding`. Claude analyzes that person's sessions, commands and MCP server usage from the past 30 days and produces a markdown guide, which the newcomer pastes as a first message to get set up quickly. For claude.ai subscribers on Team and Enterprise plans, the command can also return a share link that opens directly in Claude Code.

**Line 2.** "Any terminal" is too broad. The Shift+Enter keybinding for newlines is installed in VS Code, Cursor, Devin Desktop, Alacritty or Zed. In Apple Terminal, `/terminal-setup` turns off the audible bell instead, and in iTerm2 it turns on clipboard access so that `/copy` works.

**Line 3.** Please state the purpose and the dependency. `/web-setup` connects a GitHub account for cloud sessions, and it relies on the person's local `gh` CLI credentials.

**Line 4.** This names the wrong command, because options such as theme and model belong to `/config`. The `/update-config [request]` skill is for a settings change described in words, such as allowing a command, setting an environment variable or adding a hook. Claude then edits the matching `settings.json` file.